A commercial bakery reports Claude organization events per shift, with a changeover at 08:00 UTC. The developer wonders which report receives an event stamped exactly 08:00:00, and considers nudging one boundary by a second.

No nudge is needed with window polling on the Compliance API Activity Feed. The lower bound is `created_at.gte` (at or after) and the upper bound is `created_at.lt` (strictly before), and each window's `lt` value is reused as the next window's `gte`:

```text
early shift: created_at.gte=2026-04-20T00:00:00Z  created_at.lt=2026-04-20T08:00:00Z
day shift:   created_at.gte=2026-04-20T08:00:00Z  created_at.lt=2026-04-20T16:00:00Z
```

The windows tile without gaps or overlap, and the 08:00:00 event falls in the day shift only.

Tiling does not catch everything. An activity that is indexed after its window has closed never appears in a later window. Recovering it takes windows that overlap by a few minutes or a periodic re-query of older windows, with deduplication on the activity `id`.